# The m5-onboard pipeline, stage by stage

The m5-onboard skill, part of the cwc-makers plugin in Anthropic's claude-plugins-official repository, takes a freshly plugged-in M5Stack ESP32 board through six stages. This timeline follows them in order.

**Stage 1, Detect.** `detect.py` lists the serial ports and keeps only those belonging to a USB-UART bridge chip or to the ESP32-S3's native USB-JTAG interface. It recognizes them by vendor ID: `0x1A86` for the CH9102, `0x10C4` for the Silabs CP210x, `0x0403` for FTDI and `0x303A` for native USB-JTAG. An esptool probe then confirms the chip. Ports appear as `/dev/cu.usbmodem*` on macOS, `/dev/ttyACM*` or `ttyUSB*` on Linux and `COMx` on Windows, and pyserial hides those differences.

**Stage 2, Identify.** The same script reads the factory-test partition signature, scans the I2C bus once UIFlow is on the board, or does both. It checks the result against `references/hardware_signatures.md` and suggests a firmware variant such as Basic-16MB, Core2, CoreS3 or Cardputer-Adv. The user picks the variant with `onboard.py --variant`. No `detect.py --identify` flag exists.

**Stage 3, Fetch firmware.** `fetch_firmware.py` asks the M5Burner manifest API for the matching UIFlow 2.0 binary and saves it in the system temp directory. Later runs reuse the cached copy, and deleting it only causes another download.

**Stage 4, Flash.** `flash.py` writes the image to the board.

**Stage 5, Install apps.** This optional stage uses `install_apps.py`.

**Stage 6, Smoke test.** Also optional, `smoke_test.py` scans I2C, draws an LCD test pattern, beeps the speaker and reads the buttons.